**Q: My Python script starts a stdio MCP server locally and feeds its tools to Claude's tool runner. If the org disables the MCP connector, does my script die too?**

It does not depend on that switch. **Allow access to the MCP connector**, the organization setting in the Claude Console, doesn't affect Model Context Protocol (MCP) clients that you run yourself. Turning it off makes Messages API requests with `mcp_servers` fail, gives such batch requests an `errored` result, and stops Claude Managed Agents sessions from using MCP servers.

Your setup is the way to keep MCP tools when the connector is off: run your own client and convert its tools with the Anthropic SDK's client-side MCP helpers. In Python that means `async_mcp_tool` from `anthropic.lib.tools.mcp`, with the results passed to `client.beta.messages.tool_runner()`.